**Plan mode in Claude Code 2.1.345**

Plan mode changed in two ways in Claude Code 2.1.345, released on December 10, 2026. First, the choice of whether to use the Explore and Plan agents was left to Claude. Second, Claude began suggesting plan mode only when the right approach to the work was unclear. Running `claude --version` shows whether an installation has reached this release.